Ads Creation & Copy - Automations.app, a plugin in the Claude marketplace, drafts ads for several advertising platforms, according to its listing. These are Meta Ads for Facebook and Instagram, Google Ads, TikTok Ads, LinkedIn Ads, and YouTube Ads. For Google Ads, the format that the listing names is the responsive search ad.